**Passing the memory limit: what the server ends**

The memory limit on a thread's open scripts is enforced by ending scripts. In Claude Managed Agents with async tools (beta), once the scripts together pass it, the server ends one or more of them and closes their open calls, and the agent gets an error. The script that passed the limit might not be among those ended. In a cloud environment, an ended script's running command and that command's background processes end too, just as when the agent ends a script. The command can't clean up, so locks or partly written files can remain.